**`session_id` and `thread_id` path parameters (Amazon Bedrock)**

`session_id` and `thread_id` are the two path parameters of List Session Thread Events, the beta Claude Managed Agents endpoint on Amazon Bedrock. Both are strings. `session_id` is the unique identifier of the session that the thread belongs to, and `thread_id` is the ID of the thread whose events are listed. They fill the placeholders in this path:

```
/anthropic/v1/sessions/{session_id}/threads/{thread_id}/events
```